**Which Apollo plugin skill fits the request? A decision guide**

The Apollo plugin for Claude includes 3 pre-built skills, each of which chains multiple Apollo APIs into a complete sales workflow. Its marketplace listing says these workflows need no manual steps and no tab switching. Users ask for what they want in ordinary language, so choosing a skill mostly comes down to the goal and how it is phrased.

**When the goal is details about one person,** contact enrichment is the match. The listing illustrates it with the question "Who is the CEO of Figma?"

**When the goal is a set of new leads that fit a description,** use ICP-driven prospecting, where ICP means ideal customer profile. The listing's example is "Find me 20 CFOs at Series B fintech companies in the US with over 200 employees."

**When the goal is to get people enrolled in outreach,** one-shot sequence loading applies. Its example request is "Find and enroll decision-makers at my top 10 target accounts into my Q1 outbound sequence."

The third choice combines several operations in a single request. Apollo finds the contacts, enriches them by filling in their details, deduplicates them and bulk-loads them into the user's outreach sequence. A full enrollment summary is provided at two points: once before enrollment and again after it.